**Q: Our system prompt for Claude Opus 5 is very long, and the "be concise" instruction is only one small part of it. Is stating it once enough?**

In a long system prompt, pair the conciseness instruction with a short reminder placed near the end of the prompt. For Claude Opus 5, the reminder can be as small as this:

```text
<tone_preference>
Keep outputs reasonably concise.
</tone_preference>
```

The reminder accompanies the fuller instruction and does not replace it. Keep the main text that asks for focused, brief responses with short caveats, then add these lines close to the bottom. Explicit prompting matters here because Claude Opus 5's default user-facing responses run longer than prior Opus models'.